**Writing a TypeScript type for failed Managed Agents responses. Which fields go in it?** *I call the REST endpoints directly and want to model the failure body.*

Claude Managed Agents (beta, header `anthropic-beta: managed-agents-2026-04-01`) reports a failure with an HTTP status code plus a JSON body that has three top-level fields. `type` holds the string `"error"`, `error` is a nested object with its own `type` and a human-readable `message`, and `request_id` identifies the request.

```typescript
type ApiErrorBody = {
  type: "error";
  error: { type: string; message: string };
  request_id: string;
};
```

Give the type a general name, because nothing about this shape is particular to Managed Agents: it is the standard Anthropic API error format. The kind of failure, such as `invalid_request_error`, is in `error.type`.